Reassigning an owner or admin can break a Zoom Contact Center integration's behavior, so a developer facing a 401 from the Contact Center API should confirm that the account context has not drifted. After any scope or role change, the token should be regenerated. Both pieces of advice come from "Forum-Derived Top Questions (Contact Center)", a reference in the Zoom plugin for Claude.